**Nested references: what they do to Claude's reading**

A nested reference, in an Agent Skill, is a link that sits inside a reference file rather than in `SKILL.md`, the Skill's main instruction file. The target can be reached only by passing through another referenced file. Claude might treat such a target as something to preview, running a command like `head -100` instead of reading the whole file, and then continue with incomplete information. Authors avoid this by giving every reference file its own link in `SKILL.md`, so that references stay one level deep.